**Return to Claude.ai sign-in** takes a user back to standard Claude Desktop after they are removed from an Enterprise Admin Console organization, and **Restart** on a **Restart required** prompt does the same. At its next launch after the removal, the app can't download the organization's Claude Desktop 3P configuration. If the removed user's device blocks other accounts, it keeps the block until the block ends or someone removes it.